**Choosing how to split work in Claude Code: `/branch`, `/background`, `/batch` and subagents**

Claude Code has several commands that move or divide a session's work. They differ in where you end up afterwards.

**You want to try another approach without losing the current one.** Run `/branch [name]`. Claude Code creates a branch of the conversation at this point and switches you into it. The original is preserved, and `/resume` takes you back to it. Two neighbouring commands suit slightly different needs. `/fork` runs a copy as a separate background session and does not switch you into it. `/subtask` hands a side task to a subagent that reports back into the conversation you are in.

**You want your terminal back while the work continues.** Run `/background [prompt]` or its alias `/bg`. The current session detaches and carries on as a background agent, which you monitor with `claude agents`. The optional prompt sends one more instruction before detaching. If the current session should keep running where it is, use `/fork`.

**You have one large change that spans the codebase.** Run `/batch <instruction>`, a bundled skill (a prompt handed to Claude). It researches the code, splits the job into 5 to 30 independent units and presents a plan. After you approve, one background subagent per unit works in an isolated worktree, implements its unit, runs tests, and opens a PR or reports what happened.

**You want to define or change the subagents that Claude delegates side tasks to.** `/agents` only prints a reminder to ask Claude to create or manage them, or to edit `.claude/agents/` or `~/.claude/agents/` yourself. On v2.1.197 and earlier, the same command opens an interactive interface for creating and managing subagent configurations.